**Decision guide: picking a metric kind for a hillclimb eval**

Every entry in the `metrics` array of a `hillclimb/v2` `state.json` describes one thing the examples are graded on. Its `kind` determines how `report.html` presents the score. Ask these questions in order.

**Is the outcome yes or no?** Use `"binary"`. The report prints a percentage with counts, % (n/N), and `scale` (the upper bound of the raw score) defaults to 1.

**Is it a number with nothing to explain?** Use `"float"`. It is displayed as mean±sd, with a default `scale` of 10.

**Does each score come with written reasoning?** Use `"judge"`. The value is a float, the default `scale` is again 10, and each rep (repeated run of a case) carries its own `explanation`.

```json
[
  { "id": "cites_source", "label": "Cited", "kind": "binary" },
  { "id": "coverage", "kind": "float" },
  { "id": "clarity_rating", "label": "Clarity", "kind": "judge" }
]
```

Whichever kind you pick, `id` is required, because it is the key under which values sit in `scores{}`. It also stands in for `label` when none is given, as with `coverage` above. Supply a short label whenever the id is long: the legend has little width and shortens text with an ellipsis, so 14 characters is the recommended ceiling.

**Does the number exist only per variant, with no per-example rows?** Then it is a summary-only metric, and its value goes in that variant's `metrics` map, typed `{ [metric_id]: number }`. Do not use that map for anything present in `examples[].results`. The UI calculates such metrics from the rows and ignores the entry.